To keep an undocumented number out of a grant proposal, Claude marks the gap with [NEEDS DIRECTOR] and asks for the exact figure and its origin. Only with the answer in hand does the claim get written, as in this fictional example:

```
Since 2019 Riverbend has served 380 students annually across four school
districts. 71% advanced two grade levels in reading within twelve months
(internal pre/post assessment, 2024 program year).
```

The finished text carries precise figures and a citation. This two-step pattern is the good example given by grant-rfp-writer, a skill in Anthropic's small-business plugin.